Two requests from a hotel front-desk agent arrive seconds apart: one to extend a checkout time, one to cancel a whole group reservation. The server cleared the first and refused the second, and the developer is unsure what the hotel's backend owes in each case.

Both are custom tool calls in Claude Managed Agents (beta), which the application executes itself, and the `evaluated_permission` value on each call dictates opposite handling. The checkout extension shows `allow`, so the backend runs the tool and sends the result, unless the call closed first, as can happen after an interrupt. The cancellation shows `deny`, so the backend skips it, and the agent receives a tool result saying the call was denied. A denial made under the `auto` policy can't be overridden: sending a `user.tool_confirmation` for it is rejected with a 400 error.